Match recaps for a regional football league are written by a service on the Claude API, and its engineer has found that a cheaper model trims the weekly spend. He could ship the swap in a routine config change, and the sports editor would never be asked.

Model choice is a tradeoff lever, along with budgets, effort and multi-model architectures: each buys savings with quality. Such a lever should be adopted only after its measured quality cost is shown next to the saving and explicitly accepted.

In practice, the engineer runs the league's eval, a fixed set of matches with known scorers and results, on the current model and on the candidate, with approval for what those runs cost. He reports dollars per completed recap beside the accuracy for each. If the editor accepts that exchange, the change ships; without acceptance, the current model stays.